# Design note: a paging collector for legacy Messages usage reports

**Scope.** The collector keeps an existing job running against Get Messages Usage Report, the legacy Usage and Cost API endpoint that aggregates Messages API usage into time buckets. New work belongs on `GET /v1/organizations/analytics/usage` in the Usage and Cost Analytics API.

**First request on the Claude API.** The smallest call passes `starting_at` and nothing else:

```bash
curl -G https://api.anthropic.com/v1/organizations/usage_report/messages \
    -H 'anthropic-version: 2026-10-21' \
    -H "Authorization: Bearer $ANTHROPIC_API_KEY" \
    -d 'starting_at=2024-10-30T23:58:27.427722Z'
```

**First request on Google Cloud (Anthropic managed).** The URL and the token change, while the version header and the parameter do not:

```bash
curl -G https://claude.googleapis.com/v1/projects/$ANTHROPIC_GOOGLE_CLOUD_PROJECT/locations/global/claudeOrganization/invoke/v1/organizations/usage_report/messages \
    -H 'anthropic-version: 2026-10-21' \
    -H "Authorization: Bearer $(gcloud auth application-default print-access-token)" \
    -d 'starting_at=2024-10-30T23:58:27.427722Z'
```

The collector treats the URL and the bearer token as configuration, so one loop serves either platform.

**Paging.** One response holds at most `limit` buckets, and with the default `bucket_width` of `1d` the default limit is 7 days. After each response the collector reads `has_more`. When it is `true`, the collector copies `next_page` into the `page` query parameter of the next request by adding one line to the command:

```bash
    -d 'page=page_MjAyNS0wNS0xNFQwMDowMDowMFo='
```

The cursor is opaque, so the collector passes it back unchanged and never parses or builds one. The loop ends when `has_more` is `false`, at which point `next_page` is `null`.